**What labels does the insurance ticket example in the Claude Cookbook use?**

The classifier in "Classification with Claude", the Claude Cookbook guide published on May 19, 2024, sorts insurance support tickets into these 10 categories:

1. Billing Inquiries
2. Policy Administration
3. Claims Assistance
4. Coverage Explanations
5. Quotes and Proposals
6. Account Management
7. Billing Disputes
8. Claims Disputes
9. Policy Comparisons
10. General Inquiries

Billing appears twice, once for inquiries and once for disputes. Claims also appears twice, as Claims Assistance and Claims Disputes. The problem definition, data and labels were synthetically generated by Claude 3 Opus for the example.